# Design note: distributing a Claude plugin you built

**Context.** A team has built a Claude plugin, a package of skills, MCP connectors, and commands and agents that people add to Claude as one unit. The question is how to get it to users. The answer depends on whether those users are inside the organization or outside it.

**Option 1: inside the organization.** On Team and Enterprise plans, the builder can share the plugin with specific people or publish it to the organization. The organization's own plugin management decides how members meet a plugin, with three levels to pick from:

- available to members
- installed by default for members
- required for members

On these plans, an Owner also decides which plugin sources members see and whether members may add sources of their own.

**Option 2: the public directory.** To reach people beyond the organization, the builder submits the plugin to Anthropic's directory. Once it is published there, people on Free, Pro, Max, Ultra, Team, and Enterprise plans can find and add it.

**Constraint on option 2.** Submission is not the same as listing. Anthropic checks a submitted plugin first, and it appears in the directory only after that. Every version of a directory plugin gets automated validation and a security scan. Those checks don't cover a plugin that someone adds from a marketplace URL or uploads themselves, so users should add such plugins only from sources they trust.

**Decision.** For a plugin meant only for colleagues, use the organization route and choose among available, installed by default, and required. For a plugin meant for anyone, submit it to the directory and plan for Anthropic's check to come before the listing.